Memory stores in Claude Managed Agents (public beta) are workspace-scoped collections of text documents that persist across sessions, and one session can attach at most 8 of them. Using several suits cases where slices of memory have different owners or lifecycles. One pattern pairs a read-only shared-reference store with a read-write per-user store. Another gives each end-user, team or project its own store while all share a single agent config.